**Claude for Excel: the fully-loaded cost column example**

Claude for Excel, available on all paid plans, built a cost column in the Claude Academy HR headcount planning tutorial from this prompt: "Add a column that calculates the fully-loaded cost per employee using the rates on the Assumptions tab." Claude wrote formulas, not static values. They pull benefit rates from the Assumptions tab and apply a bonus percentage that depends on job level: 10% for ICs (individual contributors), 15% for managers and 20% for directors.